**Q: To save round trips, can I hold on to my identity provider's JWT and trade it for a new Claude API token whenever the old one expires?**

Not if that JWT carries a `jti` claim. In Workload Identity Federation, such an assertion can be exchanged only once. Sending it to `POST /v1/oauth/token` a second time counts as a replay and fails with the opaque `401` `Authentication failed`. The authentication history page in the Claude Console lists those attempts with the reason `jti_reused`.

Retry loops that resend the same JWT hit this, and so does a refresh that rereads a token which hasn't rotated yet. Mint a fresh assertion for each exchange.